**Glossary of statement IDs that guard an EFS customer-held bucket**

Each policy statement in the Terraform setup for an Enterprise Frontier Safeguards (EFS) bucket in Amazon S3 has a `Sid`. The bucket policy holds the first five below: four denies that apply to principal `*`, and one allow. `<role_digest>` means the 20 characters computed from `organization_id`, `user_profile_id` and `bucket_name`.

**`NobodyHardDeletesSlabVersions`** (deny). It refuses `s3:DeleteObjectVersion` under `slab/` and `safeguards-data/slab/`.

**`OnlyThisStacksAnthropicRoles`** (deny). A role called `anthropic-efs-*` is refused `s3:*` unless it belongs to the bucket's AWS account and fits `anthropic-efs-<role_digest>-*`.

**`NoAnthropicRoleUnderAPath`** (deny). An `anthropic-efs-*` role under an IAM path is refused `s3:*`. Because of these two statements, your own roles that need the bucket, including the one running Terraform, should have no `anthropic-efs-` in name or path.

**`RequireTls`** (deny). When `aws:SecureTransport` is `false`, `s3:*` is refused on the bucket and on its objects.

**`S3DeliversInventoryReports`** (allow). The service `s3.amazonaws.com` gets `s3:PutObject` and nothing more, on `inventory/*` and `safeguards-data/inventory/*`. Three conditions apply: `aws:SourceAccount` is the bucket's account, `aws:SourceArn` is the bucket, and `s3:x-amz-acl` equals `bucket-owner-full-control`. The `maintenance` role fetches the reports through `s3:GetObject`.

The last two entries belong to the trust policy of the five retained-data roles, named `anthropic-efs-<role_digest>-` plus `ingest`, `read`, `maintenance`, `media-erasure` or `verify`.

**`AnthropicRolesAssumeWithExternalIdAndPurpose`** (allow). `sts:AssumeRole` succeeds only when four tests pass together: `aws:PrincipalOrgID` is Anthropic's AWS organization, `aws:PrincipalArn` matches `anthropic-storage-broker-*` in Anthropic's account, `sts:ExternalId` is the bucket's value, and `sts:SourceIdentity` is one listed for that role.

**`AnthropicRolesNameTheirPurpose`** (allow). It grants `sts:SetSourceIdentity` with the same tests except the external ID.